**Dependency cleanup when finishing an upgrade to `anthropic` 1.x**

Finishing a move from the `anthropic` Python SDK 0.x to 1.x involves a removal as well as additions. The `anthropic` requirement moves to 1.x, `httpx2>=2.0` is declared if the code imports `httpx2`, and the lockfile is regenerated. One package left over from a 0.x setup should go away in the same pass, provided the project had it in the first place. That package is `httpx-aiohttp`, and running `pip uninstall httpx-aiohttp` clears it from the environment.